A security reviewer at a software company receives a request from developers who want an AI helper in their terminals. Installing it would pull third-party packages onto work laptops, and she wants to know whether others have hesitated at the same point.

Stripe did. According to Anthropic's customer case study, Stripe needed a CLI-native coding assistant, meaning one built for the command line, that met enterprise security requirements. Security concerns initially blocked the deployment of Claude Code. Stripe could not simply let engineers install whatever they wanted, because supply chain attacks are a real concern and random JavaScript packages on corporate laptops posed unacceptable risk. The block was resolved when Stripe collaborated with Anthropic to produce a signed enterprise binary of Claude Code that bypassed the npm dependency chain.